An identifier starting with `slch_` names a channel in Anthropic's Terraform resource for Claude Tag Slack channels, `anthropic_beta_claude_tag_slack_channel`. For the instructions and model settings, the channel's own identifier of this form is exposed as a string marked read-only. The attribute is `slack_channel_id`, and it lives in the `slack_channel` block of `sources.model` or `sources.instructions`.

```text
sources.model.slack_channel.slack_channel_id
sources.instructions.slack_channel.slack_channel_id
```